**Which sample backs the Zoom plugin's Probe SDK guidance**

To see whether Zoom Probe SDK documentation matches sample code, the docs can be compared with a sample project, and the sample used for that comparison in the Zoom plugin for Claude is `zoom/probesdk-web`. The results, both confirmed patterns and places where docs and sample disagree (called drift), appear in the sample validation and drift notes of the plugin's Probe SDK skill. That plugin is partner-built and is published in the anthropics/knowledge-work-plugins repository on GitHub.